When one oncall hands over to the next, the incoming person is taken through the open items, and their confirmation is recorded as an acknowledgement at the top of the report. That report is the posted summary itself: each figure in it links back to where it came from, and the outgoing person can fix mistakes in place. Runs with nobody attending begin with a run-summary block and a chart by day. Triggered by a schedule or a request, this is the `oncall-handoff` skill of Anthropic's claude-tag-oncall plugin.